While reconciling usage for a chemistry tutoring service, an analyst assumes that requests Claude Fable 5.2 declined before writing anything were free and harmless. She also worries that retrying them on a second model means paying again to cache a long prompt.

Her first assumption is unsafe. For a Claude Fable 5.2 refusal that arrives ahead of any output, the refusal category decides whether it is billed. Billed or not, the request uses up part of the account's rate limits, so capacity planning has to count it. Her second concern is addressed by fallback credit. Fallback means retrying a refused request on another model, and fallback credit refunds the prompt-cache cost of that model switch. Her report should group the refusals by category before it assigns them any cost.